A developer may find that Claude Code requests pass through the organization's gateway proxy while still counting against a claude.ai subscription's usage limits and billing. This happens when a saved claude.ai login is still the active credential because neither a gateway credential nor a company sign-in is in place. The configuration that produces it is setting `ANTHROPIC_BASE_URL` alone.